Marta runs IT for a game studio. She pushed an OpenTelemetry collector address to every laptop through Claude Code's managed settings file, and a gameplay programmer now says the export address in his shell profile has stopped working.

This is expected on Claude Code v2.1.217 or later. When an administrator sets an `OTEL_EXPORTER_OTLP_*` variable in managed settings, Claude Code removes conflicting developer-set variables at startup and writes a warning to the debug log. The programmer can find that warning by launching with:

```bash
claude --debug-file <path>
```

Marta should check one exception first. These locking rules are not the ones that apply to sessions exporting to the Enterprise Admin Console's collector. On v2.1.331 or later, `/status` shows a **Telemetry** row only for terminal sessions that get their collector from the console.